**Token endpoint**, within the **Tunnel OAuth configuration** setting of a Claude Enterprise MCP tunnel connector, takes an `https://` URL on the tunnel hostname of the authorization server's route. A route named `auth` gives a value like `https://auth.abc123.tunnel.anthropic.com/oauth/token`. **Registration endpoint (optional)** follows the same pattern, for example `https://auth.abc123.tunnel.anthropic.com/oauth/register`. Dynamic client registration requires the registration URL. When you use your own OAuth client, that field must be blank.